**I'm porting our "uncap this session" function from Python to Go, and `budget=None` has no obvious equivalent. What do Go and the other SDKs use for Managed Agents?**

Each SDK has its own way of sending `"budget": null` in a Claude Managed Agents (beta) session update:

- Go: `Budget: param.NullStruct[anthropic.BetaManagedAgentsBudgetLimitParam]()`
- TypeScript: `budget: null`
- Ruby: `budget: nil`
- Java: `.budget(Optional.empty())`
- C#: `Budget = null`
- PHP: `requestOptions: ['extraBodyParams' => ['budget' => null]]`
- Rust: `.budget(Nullable::Null)`
- CLI: `--budget null`

All of these remove the session's budget, its hard spend ceiling, and resume the work that the budget paused. The removal is irreversible for that session in every language: it can't be given a new budget afterward. To keep a cap in place, change the budget's amount instead.